Existing standards-based tooling can parse the checkpoints, tiles and proofs of the Access Transparency transparency log (beta, Anthropic's Compliance API). The log follows an open format in which a server publishes signed checkpoints, meaning statements that commit to all entries so far, alongside static tiles of hashes and entries that can be cached. Because the hashes are available to fetch, a client is able to compute each proof itself. The specification defining this format is C2SP tlog-tiles.